Ivan wants his cost dashboard to separate code-searching helpers from planning helpers and from the team's own `invoice-checker` agent.

Claude Code's `x-claude-code-agent-type` gateway hint header reports the kind of subagent behind a request. The value is a built-in type name such as `Explore`, `Plan`, or `general-purpose`; `custom` for a user-defined agent; `teammate` for an agent team member running in the lead's process; or `fork` for a fork.

Two limits shape the dashboard. A user-chosen agent name is never sent, so `invoice-checker` appears only as `custom`. The header is also present only on a subagent's own turns: its compaction or side requests keep the agent ID but carry no type.

Hint headers require Claude Code v2.1.273 or later. Ivan's LLM gateway sits at a custom base URL, so he needs `CLAUDE_CODE_GATEWAY_HINT_HEADERS=1`.